A school district analyst notices many blank cells in a bus ridership file and needs to know which columns still hold enough values to use. The `/explore-data` skill in Anthropic's knowledge-work-plugins data analyst plugin tells Claude to give each column a completeness score based on its non-null share, meaning the percentage of rows where the column has a value. There are four bands:

- **Complete** (>99% non-null) is Green.
- **Mostly complete** (95-99%) is Yellow, which means investigating the nulls.
- **Incomplete** (80-95%) is Orange, which means understanding why values are missing and whether it matters.
- **Sparse** (<80%) is Red, and the column may not be usable without imputation, that is, filling in missing values.

If the route column were 97% filled, it would be Yellow and call for a look at the nulls. A column only 70% filled would be Red.